Reading a live article or PDF during a single request works whichever Claude model an application has picked, as long as the request goes through the Messages API on the Claude API, Claude Platform on AWS, or Claude Models on Google Cloud (Anthropic managed). The capability behind this is the web fetch tool, named `web_fetch`. This Python SDK call adds it:

```python
client = anthropic.Anthropic()

response = client.messages.create(
    model="claude-opus-5-6",
    max_tokens=4096,
    messages=[
        {"role": "user", "content": "Summarize https://example.com/article"}
    ],
    tools=[{"type": "web_fetch_20250910", "name": "web_fetch"}],
)
```